**Sample payload for a test fixture?**

*Need a realistic JSON fixture: a person's first attestation on a Security posture control, as the Compliance API Activity Feed returns it.*

This one records an Accepted risk attestation on a control that had none:

```json
{
  "id": "activity_01Hq7ZtYc4Vb2NmKx8RsPd3W",
  "type": "org_security_control_attestation_updated",
  "created_at": "2026-10-20T15:04:00.220114Z",
  "organization_id": "org_01JuY4bkwkH1x4PodBJaWmh2",
  "organization_uuid": "91012d09-e48b-438e-a489-1bebfd8fa6f9",
  "actor": {
    "type": "user_actor",
    "email_address": "priya@example.com",
    "user_id": "user_01WxYzAbCdEfGhJkMnPqRsTu",
    "ip_address": "192.0.2.34",
    "user_agent": "Mozilla/5.0..."
  },
  "control": "directory_sync_enabled",
  "action": "attested",
  "status": "accepted_risk"
}
```

The actor is a `user_actor` because a person made the change, and it carries the email address, user ID, IP address and user agent. `previous_status` is absent because `action` is `attested`. `review_date` is absent too, which is what you see when an attestation is saved with no end date.